**Q: I assumed every Fable model could change effort mid-conversation through a system message. Is that true, and which Claude models can do it?**

Not every one. Claude Fable 5 does not support per-message effort, the beta feature that sets a new effort level through a system message. These model IDs do support it:

* `claude-fable-5-2` and `claude-fable-5-1`
* `claude-mythos-5-2` and `claude-mythos-5-1`
* `claude-opus-5-6`, `claude-opus-5-5` and `claude-opus-5`
* `claude-sonnet-5-6` and `claude-sonnet-5-5`
* `claude-haiku-5-5`

All ten have the feature on the Claude API. Some cloud platforms offer it on fewer models. On Amazon Bedrock's Messages API, for example, it covers Claude Fable 5.1, Claude Mythos 5.1 and Claude Opus 5.5.